A principal hears two worries in the staff room. A veteran teacher fears that AI tools make her years of subject knowledge irrelevant, while a newer colleague has begun letting AI drafts settle what gets taught.

Claude Academy's "AI Fluency for K-12 Educators" course takes a position that speaks to both: AI accelerates a teacher's work but does not replace expertise, and the teacher is still the decision-maker. The course illustrates this with Ms. Okafor, a 7th grade science teacher who uses AI to draft an informational text and then relies on her content expertise to evaluate and revise it.

The principal can frame the staff's use of AI the same way. The tool speeds up drafting. The veteran's knowledge is what judges the draft, and the newer teacher still decides what goes in front of students.